Mei is halfway through a computer science degree and irritated. Her roommate pastes programming assignments into an AI and is done in minutes, while Mei spends whole evenings having her assistant question her about recursion. She wonders whether the slower route is worth it.

Claude Academy's AI Fluency for Students course addresses this trade directly in its lesson "AI as a learning partner". It acknowledges that genuine learning with AI takes more effort than shortcuts. It also holds that this harder path builds real understanding, capability and confidence, and that those serve students in exams, interviews and their careers. The approach it recommends is the one Mei is already taking: keep Claude or another assistant in the role of tutor or coach, and make sure she can explain and apply everything she submits, even where AI helped.